**I was taught that the `anthropic.compaction` span is the place to look up which model ran a compaction in Claude Managed Agents. Is that still right?**

Not anymore. On December 16, 2026, API tracing (OpenTelemetry spans exported for Claude API activity) began covering compactions in Managed Agents sessions. With that change, a compaction's model and token usage moved to the spans for its model requests.

Any saved query, alert, or report that reads the model or the token usage from the `anthropic.compaction` span needs updating. Point it at the spans for the compaction's model requests, which now hold both values. Search your tracing backend's saved queries for `anthropic.compaction` to find the ones affected.